A backend developer keeps several terminal windows open, each running Claude Code on a different branch. After lunch, one window stops with a complaint about the login while the others look fine, and she wonders whether her account has a problem.

The message names the cause. Claude Code prints one of these when its attempt to renew the login collides with another Claude Code process:

```
Could not refresh your login because another Claude Code process is refreshing it
Failed to refresh OAuth token: another Claude Code process is refreshing it or exited mid-refresh
```

The second wording adds a possibility: the other process may have exited partway through its refresh. The OAuth token in that line is the login credential being renewed. Both messages are authentication errors, so she looks them up under Authentication in the Claude Code error reference.